**Q: If I switch `ant` profiles and rerun setup in the Sentry autofix quickstart, I'll end up with duplicate agents in the other workspace, won't I?**

No. In the Sentry autofix quickstart from `anthropics/claude-quickstarts`, the lockfile `claude-lock.json` records the organization and workspace along with the resource IDs. Running `ant apply` under a different profile is refused rather than silently creating copies. Run `ant auth status` first to check which profile you are on. When `ant apply` prints `refusing to apply`, the project's `CLAUDE.md` instructs Claude to show the user the reason for the refusal before reaching for `--force`.